The founder of a young biotech company is about to back her first human study and is unsure which jobs fall on the company rather than on the hospitals enrolling patients.

That company is the sponsor, and Anthropic's clinical-trial-protocol skill (anthropics/life-sciences repository) lists the sponsor's duties in its guidance for protocol Section 10.5, Key Roles and Study Governance. The sponsor has overall oversight and provides funding. It makes the regulatory submissions: the IND (investigational new drug application) or IDE (investigational device exemption), safety and annual reports, and amendments. It also handles monitoring and quality assurance (QA), safety reporting, study supplies and site support. Data management, including the electronic case report form (eCRF) and the database, is the sponsor's job too. At closeout, the sponsor produces the final report, posts the results and archives the study.